To lower both the cost and the latency of Claude API requests, the platform can cache the prefix of a prompt, a feature named prompt caching. Developers who also clear tool results or earlier thinking blocks through context editing (in beta, header `context-management-2025-06-27`) should not treat the two features as independent, because context editing and the cache interact.